An engineering manager is onboarding eight new hires and assumes the company's Claude Code restrictions are always active from the first keystroke on a fresh laptop.

With server-managed settings (the policy set in the claude.ai console on Team and Enterprise plans), a first launch has no cached copy. When a developer signs in at startup, such as on a first run or after `/logout`, Claude Code waits up to five seconds for the fetch before opening the session. Settings that need security approval apply once the developer approves them. A developer might start using the session while the fetch continues, before the settings load and restrictions take effect.

The manager should tell new hires to expect a possible approval step. On a Team or Enterprise login saved by the CLI or VS Code extension, Anthropic usually requires the settings before a session starts, and that requirement takes precedence.